Which Claude models let a request explicitly ask for no thinking with the `disabled` type? Claude Opus 4.8 and Claude Opus 4.7 do. Claude Opus 5.6, Claude Sonnet 5.6, Claude Opus 5.5, Claude Sonnet 5.5 and the Claude Fable 5, 5.1 and 5.2 models answer with HTTP 400 from the Claude API. A request bound for one of those Fable models should carry no `thinking` parameter at all, in place of `thinking: {type: "disabled"}`.